**ITU-R BT.601 conversion in the Zoom Windows Video SDK skill**

ITU-R BT.601 is the standard that the Zoom plugin's Windows Video SDK skill follows when converting raw YUV420 frames to RGB. Its `ConvertYUV420ToRGB` function uses integer math only. It offsets Y by 16 and U and V by 128, multiplies by fixed coefficients, adds 128, shifts right by 8, and clamps each channel to [0, 255].

```cpp
int C = Y - 16;
int D = U - 128;
int E = V - 128;

int R = (298 * C + 409 * E + 128) >> 8;
int G = (298 * C - 100 * D - 208 * E + 128) >> 8;
int B = (298 * C + 516 * D + 128) >> 8;
```